A product manager at an online furniture retailer has promised customers a new delivery-tracking screen. Her lead developer wants the team to spend the coming months overhauling the old order code instead. Both assume that one project has to wait for the other, and she wonders whether that assumption is right.

Anthropic disputes it in The Code Modernization Playbook, its guide on claude.com for IT and engineering organizations. The playbook's claim is direct: "You don't have to choose between code modernization and shipping your next great feature." Code modernization here refers to work such as upgrading legacy systems, migrating a codebase to Python or Java, or breaking a monolith into microservices.

Alongside that argument, the playbook says it offers strategies for identifying modernization opportunities with a high return on investment that align with strategic business objectives. The manager and developer can read it at https://claude.com/resources/guides/the-code-modernization-playbook before setting their schedule.